**I'm writing the runbook for our Claude model upgrade and need a "where to turn when stuck" box. What belongs in it?**

Four entries, each matched to a kind of question. Anthropic's Claude Platform documentation names these for help with a model migration:

| Need | Where to go |
|---|---|
| Detailed specifications | API overview |
| Performance comparisons | Models overview |
| API updates | Claude Platform release notes |
| Any issues encountered during migration | Contact support |

The first three are references that an engineer can read on their own. The fourth is a contact route, open for any issue that arises while migrating. Above the box, link the migration guide for your target model, for example the "Claude Haiku 5.5 migration guide" if the upgrade is to Claude Haiku 5.5.